A maintainer tries to apply a saved patch from a recorded experiment to today's code, and part of it is rejected. She also sees that her own results folder has a file that the recorded one lacks. Both are expected in Anthropic's `anthropics/single-agent-loop-kit` repository, because the run in `examples/support-desk/example-run/` used the kit as it was on 2026-10-08, and the kit has changed since.

The eval runner now also writes a `run.json` beside the results, and the comparison script `compare.py` prints more than it did then. The patch is `fold-returns.diff`, the code change that folded the returns subagent into the main agent. Its app part still applies to the current example. Its test hunk does not, because `tests/test_kit.py` has moved on. She can apply the app part to the current example and should expect the test hunk to fail to apply.